A front-end developer spent twenty minutes steering Claude Code, Anthropic's agentic coding tool, down a refactoring path that turned out to be wrong. She wants the files back as they were, and she also wonders how close she is to the ceiling of her subscription.

Version 2.0.0 of Claude Code added a command for each need. The first rewinds a conversation to undo code changes, and the second shows plan limits:

```
/rewind
/usage
```

Since she works in VS Code, one more item from that release concerns her: 2.0.0 shipped a new native VS Code extension. The app may also look different from her 1.0.x memories, because the changelog for 2.0.0 lists a "Fresh coat of paint throughout the whole app".